**Adding several capabilities to Claude at once in Claude for Government**

Someone using Claude Desktop in a Claude for Government deployment may want to give Claude new skills, slash commands, sub-agents, or hooks with one action. The unit that delivers these together is a package whose installation takes a single step. Claude Desktop calls this package a plugin, and the four kinds of capability named here are examples of what it can carry.